**I'm a librarian cataloguing AI literacy resources for our campus. For AI Fluency for students, I need the copyright holders, the license, and any funding acknowledgment. What should I record?**

For the Claude Academy course AI Fluency for students, the copyright line is 2025, held by Rick Dakan, Joseph Feller, and Anthropic. The course is released under the CC BY-NC-SA 4.0 license. As for funding, the work was supported in part by the Higher Education Authority (Ireland) through the National Forum for the Enhancement of Teaching and Learning. The acknowledgments also state that the course is based on The AI Fluency Framework by Dakan and Feller.